Shoppers chatting with a smart-thermostat maker keep asking whether a new model ships next year and how the device compares with a rival brand. The company wants its assistant to discuss neither topic.

Both cases are covered by guardrails, the numbered dos and don'ts in the prompt of Anthropic's customer support agent guide for Claude. In its Python constant `ADDITIONAL_GUARDRAILS`, written for the fictional Acme Insurance, rule 3 reads "Do not speculate about future product offerings or company plans" and rule 5 reads "Do not mention any competitor's products or services." Neither refers to insurance, so the thermostat developer copies them word for word:

```python
ADDITIONAL_GUARDRAILS = """Please adhere to the following guardrails:
1. Do not speculate about future product offerings or company plans.
2. Do not mention any competitor's products or services.
"""
```

The first line addresses the roadmap question and the second addresses the comparison. As in the guide, this string goes last when the prompt's parts are joined.